**Is the storefront MCP server in commerce-agents just a reference, something I'm meant to swap out?**

Yes. `storefront-mcp-server/` in Anthropic's commerce-agents repository is a reference MCP server over a `StorefrontBackend`, and it is the part a deployment replaces. You can start it locally with:

```bash
python shopping-agent/managed-agents/storefront-mcp-server/storefront_mcp_server.py
```

It then serves `127.0.0.1:8200/mcp`. The shopping agent hosted on Managed Agents (beta) connects over HTTPS, so you reach that local address through an HTTPS tunnel or your own gateway, as the server's README explains. The identity section of that same README describes the change a production deployment makes, and `docs/safety.md` covers what the server enforces.